**Keeping `httpx` tracing and mocking libraries working with Python SDK v1.0**

Tracing and mocking libraries often work by patching `httpx`, but version 1.0 of the Anthropic Python SDK (August 20, 2026) sends its requests through a different package. Code that passes its own `http_client`, `Timeout`, or transport has to construct those objects from the new package as well, whereas the `DefaultHttpxClient` helpers stay as they were. The replacement is the maintained, API-compatible fork `httpx2`. For libraries that patch the old name, run `alias_httpx()` when the app starts:

```python
import httpx2
httpx2.alias_httpx()  # at startup
```